On September 13, 2026, the Model Context Protocol proposal for a Skills extension was merged, and it holds Final status. The extension concerns agent skills, which are structured instructions for agent workflows, and the Skills Over MCP Working Group now focuses on implementation support, interoperability and evolution of what was published. The proposal's number is SEP-2640.